Event deltas are an opt-in feature of Claude Managed Agents session event streams. A client enables them by adding the `event_deltas[]` query parameter to this endpoint:

```
GET /v1/sessions/{session_id}/events/stream
```

With the parameter set, the stream carries `event_start` and `event_delta` events. They preview the text of an agent message while it is being generated, ahead of the complete `agent.message` event.